The `defer_loading` property, when `true`, keeps a Claude API tool out of the initial system prompt. The tool is loaded on demand once tool search returns a `tool_reference` for it.

```json
"defer_loading": true
```

Such a load can happen during a conversation without invalidating an existing prompt cache entry. A deferred tool can't carry `cache_control`, so cache breakpoints belong on tools that aren't deferred. The computer use and browser use toolsets set the property per member inside `configs`, and the wait tool doesn't accept it.